A mid-conversation system message is the way to update instructions on Claude Fable 5.2 for code from Claude Opus 4.7 or earlier that used to rebuild the conversation history for that purpose. Send the message instead of reconstructing earlier turns. A second steering technique changes for code from Claude Opus 4.5 or earlier: assistant prefills, in which the request supplies the start of the assistant's reply, are replaced with instructions in the system prompt.